**Q: We launched a feature this morning on Claude Platform on AWS and I want to watch spend as it happens. Where do I look?**

Use the Claude Console, which provides a real-time cost breakdown for Claude Platform on AWS. You reach it through the AWS Console.

AWS Cost Explorer serves a different purpose here. It shows this spend as aggregated Claude Consumption Units (CCUs), the billing unit that Anthropic reports to AWS Marketplace hourly at a fixed $0.01 USD each. That view suits a question such as "what is our total?", and dividing the CCU count by 100 gives dollars. For launch-day monitoring, where you want the spend broken down and current, the Claude Console is the better fit.